Webhook deduplication in the claude-quickstarts Cloudflare Containers demo works on the event ID and is kept in the isolate's memory. The Worker tracks "handled" and "in flight" deliveries separately. This is best effort, since Cloudflare may serve a retry from another isolate. Nothing in the demo depends on it, for two reasons: claiming a work item is atomic on the server, and a session's container is get-or-create, meaning an existing container is reused rather than started again.